**We're on Google Cloud. Does middleware cover Managed Agents calls there?**

*Short version: Anthropic SDK middleware plus Managed Agents, on Google Cloud. Supported, and at what status?*

That depends on which Google Cloud offering you use. Middleware, the SDK hook that intercepts requests and responses, is in beta for Managed Agents on Claude Models on Google Cloud (Anthropic managed), with all models. The same beta status applies on two other platforms, the Claude API and Claude Platform on AWS, which makes three in total. Claude Models on Google Cloud (Google managed) is not among them: middleware support there is listed for the Messages API only. On any of the three, middleware runs on your client's calls to the Managed Agents API and does not see the model calls inside the agent's loop.